# Myths and Realities About Eval Scores After a Hill-Climb

The `/claude-api hillclimb` workflow improves a Claude-powered app over repeated rounds against a fixed eval. Four beliefs about its results tend to mislead.

**Myth: any positive test delta is a win.**
A delta between baseline and winner can be indistinguishable from zero. That is the case when their confidence intervals overlap, or when a paired test over cases isn't significant. The report then states this plainly and recommends not merging. An honest "this didn't move the needle, here's what I'd try with more budget" serves the app's owner better than a dressed-up marginal gain.

**Myth: every zero means the app couldn't do the task.**
Cases also score zero through refusals, harness or serving errors, and timeouts. One failure rate blends all of these with genuine capability misses, so a report on mixed causes gives a count for each.

**Myth: a gap between two models measures their capability.**
It does so only after failures have been classified for each model. Suppose the harness, meaning the code that runs the eval, rejects a tool-calling convention that just one model uses. Those failures are a harness bug that confounds the comparison. The gap is reported both with those attempts and without them.

**Myth: a better prompt is better for every model.**
Failures are model-dependent, and a win measured on one model doesn't transfer by default. When the tuned artifact will serve more than one model, the winning version is re-run once on the other model or models before anyone recommends it, and the numbers are shown per model.